Once the pilot of unified Claude is behind an organization, people are told what changes and are handed a first task. Those two actions close the four-stage move to the experience that unites chat and Cowork. The Claude Academy collection "Move your organization to unified Claude," aimed at Enterprise Owners, admins and security teams, calls this last stage "Roll out to everyone."